**Q: What actually happened to Claude Cowork? A coworker told me it's not a separate thing anymore.**

Your coworker is right. On September 16, 2026, Anthropic announced that Claude Cowork, which it had built as a separate place for bigger work, and Claude chat were merging into one Claude. The announcement was titled "Claude Cowork and chat are now one Claude." With the merger, a quick question and a larger job, such as a report due at noon, go to the same place. Anthropic said Claude takes a handed-over task from there and keeps working on it even after the user has closed their laptop. The change began rolling out that day on Pro, Max, and Ultra plans over the following weeks, with more plans to follow.